`chat_metrics`, `claude_code_metrics`, `cowork_metrics` and `office_metrics` are the per-surface fields on each row returned by Get Connector Usage (`GET /v1/organizations/analytics/connectors`), a beta Claude API endpoint for Claude Enterprise organizations that requires a `read:analytics` key. They hold one connector's activity in Claude.ai, Claude Code, Cowork and Office Agent respectively. The Office Agent field has one more level: `office_metrics` contains `excel`, `outlook`, `powerpoint` and `word`, each with the connector's metrics inside that Office product.